Jonas inherited an agent built on the Claude Agent SDK and is trying to work out where each of its behaviors comes from. He reads the system prompt setting, yet several habits aren't explained by it.

The SDK shapes behavior through several channels. Two change the system prompt directly: `append`, which adds instructions after the `claude_code` preset (the Claude Code CLI's prompt), and a custom prompt string. An output style, a saved set of instructions for role, tone and output format, changes the instructions Claude Code gives Claude for every response.

Other influences sit outside the system prompt. The SDK reads CLAUDE.md, a file of project context and instructions, and injects its content into the conversation, so it acts alongside whichever system prompt was chosen. Skills, hooks and permissions also affect behavior from outside the system prompt. Jonas should check each of these.